**Q: What does the TypeScript SDK offer for managing RBAC groups? I'm guessing updates go through PATCH.**

Updates use POST. The Anthropic TypeScript SDK manages RBAC (role-based access control) groups through the beta resource `client.beta.organization.rbacGroups`.

```ts
const groups = client.beta.organization.rbacGroups;
await groups.create({ ...params });
await groups.retrieve(rbacGroupID);
await groups.update(rbacGroupID, { ...params });
await groups.list({ ...params });
await groups.delete(rbacGroupID);
```

On the collection path /v1/organizations/rbac_groups, `create` sends POST and `list` sends GET. On /v1/organizations/rbac_groups/{rbac_group_id}, `retrieve` sends GET, `update` sends POST and `delete` sends DELETE. You get a `BetaRBACGroup` from `create`, `retrieve` and `update`, a `BetaRBACGroupsPageCursor` from `list`, and a `BetaDeletedRBACGroup` from `delete`.